# Comparing Reports Across Channels in Windsor.ai for Social Media

Cross-channel comparison is the stated aim of Windsor.ai for Social Media, a connector in the Claude marketplace. Its listing calls it a focused workspace for organic social, and says that it links Instagram, Facebook, TikTok, YouTube, LinkedIn, Threads and Google Business Profile accounts so that reach, engagement and follower growth can be set side by side. The measures on offer differ by platform.

| Platform | Reports a user can ask for |
|---|---|
| Instagram | Followers, reach, views, interactions, Reels average watch time and skip rate |
| YouTube | Views, watch time, subscribers, traffic sources, search terms, retention and comments |
| TikTok | Views, likes, comments, shares and follower changes |
| Facebook Pages and LinkedIn Pages | Impressions, reactions or likes, comments, shares and follower growth |
| Threads | Post views, likes, replies, reposts and quotes |
| Google Business Profile | Search and Maps views, search keywords, calls, website clicks, direction requests and reviews |

Views appear for Instagram, YouTube, TikTok and Threads, and as Search and Maps views for Google Business Profile, while Facebook Pages and LinkedIn Pages are listed with impressions.

Audience figures go by several names: followers on Instagram, subscribers on YouTube, follower changes on TikTok, and follower growth on Facebook Pages and LinkedIn Pages.

Search data is listed for two platforms, as search terms for YouTube and search keywords for Google Business Profile. Calls, website clicks and direction requests are listed only under Google Business Profile.